Name, domain, title and firmographics fill in on a newly saved Common Room record when the create call includes a Prospector ID, either `prospectorCompanyId` or `prospectorContactId`. Only companies and contacts that the seller approved are created. In the prospect skill of the partner-built Common Room plugin, the tool that Claude is told to call for this save is `commonroom_create_object`.